**Change request: enable code execution for the analytics assistant on Microsoft Foundry**

**Reason.** The assistant calls Claude Sonnet 5.6 through Claude in Microsoft Foundry, on a deployment that is Hosted on Azure. Code execution is available only for deployments Hosted on Anthropic, and requests that use it against the current deployment return `400 Bad Request`. Claude Sonnet 5.6 is offered in both hosting options.

**Steps.**

1. Create a deployment of the Hosted on Anthropic version of Claude Sonnet 5.6 and name it `analytics-sonnet-anthropic`.
2. Release the application with `analytics-sonnet-anthropic` in the `model` parameter. Foundry expects the deployment name there, and it matches the model ID only when the default name is kept.
3. Wait until traffic has moved, then delete the Hosted on Azure deployment. It stays in place until that point.

**Placement.** The new deployment goes into the Foundry resource already in use. With that choice the endpoint URL and authentication stay as they are, and the deployment name is the only setting the move alters. The alternative, a newly created resource, was declined because the application's endpoint and credentials would both have to be repointed.

**Budget note.** Claude in Microsoft Foundry bills through the Azure Marketplace in Claude Consumption Units (CCUs), and the charges appear on the Azure bill. CCUs are not bought ahead as credits, so this change involves no CCU balance to carry over and no commitment to adjust.